**A tool entry with no tool name**

Sana connects her company's ticketing system to Claude through an MCP server. One morning her Managed Agents trace contains a tool entry whose name ends before the tool's name.

She is looking at the OpenTelemetry span `anthropic.mcp_tool_use <tool>`, which covers each use of an MCP tool. It appears in three places:

* **Anthropic SDK:** a tool from an MCP helper that the Messages tool runner or the session tool runner runs
* **Messages API:** a tool from the MCP connector
* **Managed Agents:** an MCP tool that the agent uses

On Managed Agents, if the connection to the MCP server fails, the span name doesn't include the tool name. Sana's nameless entry points to a failed connection. Her dashboard should match on the prefix `anthropic.mcp_tool_use`, so that these spans aren't dropped.